**Q: A colleague told me one engineer built Money Forward's whole MCP Server alone with Claude Code. That sounds like a stretch, but did it happen?**

Your colleague is right, according to Anthropic's case study. Tamai Ayumi, a Staff Software Engineer at the Japanese financial software company Money Forward, built the entire Money Forward Cloud MCP (Model Context Protocol) Server solo in three months. Tamai Ayumi described the work this way: "I built Money Forward's entire MCP Server in three months using Claude Code. It implemented my plans and reviewed code—essentially acting as my only colleague on the project. I couldn't have done it without Claude Code."